**Fresh server, and the agent can't look anything up online**

*We stood up self-hosted Claude Managed Agents yesterday. I want an agent that checks release pages on the web. Is there a step I'm missing, or is it just a matter of choosing the built-in tools like on the hosted service?*

There is a step before that. On a self-hosted server, agents can't search or fetch until web tools are turned on, so have that done first. Also find out which inference provider the server uses, because the provider determines which web tools exist. Don't design the agent around both search and fetch until you've confirmed which of them your provider offers. After that, the hosted Tools guide covers how to choose built-in tools or add custom ones.